At a 3D printing bureau, a quoting assistant built on the Claude Messages API hands slicing jobs to an async tool. The code builds the next user message in reading order: a note such as "the customer prefers nylon," followed by the finished slicing estimate.

That order is wrong on a message thread, the beta feature (header `message-threads-2026-08-12` on every request) that stores the conversation briefly so later requests send only new messages. The estimate is a late result, meaning an async call's result delivered on a later request. It belongs in the first message of the continue request, the one with `"thread": {"type": "continue", "previous_message_id": "<previous response id>"}`, and it precedes any text in that message.

Correct ordering doesn't rule out failure. Every late-result delivery can return a 404 with code `thread_not_found`, even on a thread used moments before, so the code needs a replay path from its own history.